# Code review checklist: signing and opening a Zoom RTMS signaling connection

A reviewer can compare an RTMS client against the low-level example in the Zoom plugin's RTMS connection reference (`partner-built/zoom-plugin` in the knowledge-work-plugins repository). The signaling connection is the WebSocket that carries RTMS control messages, and the example authenticates it with a signature.

**The signature**
- The algorithm is HMAC-SHA256, and the result is encoded as hex.
- The key comes from the `ZOOM_CLIENT_SECRET` environment variable.
- The signed text has three parts separated by commas, in this order: `${ZOOM_CLIENT_ID},${idValue},${rtms_stream_id}`. Here `idValue` is the meeting UUID or the Video SDK session ID from the webhook.

**The connection headers**
- The socket URL is the webhook's `server_urls` value.
- `X-Zoom-RTMS-Stream-Id` holds the stream ID.
- `X-Zoom-RTMS-Signature` holds the HMAC signature described above.

```javascript
const signalingWs = new WebSocket(server_urls, {
  headers: {
    'X-Zoom-RTMS-Stream-Id': rtms_stream_id,
    'X-Zoom-RTMS-Signature': signature
  }
});
```

**The handshake body**
- The signature appears a second time, as the `signature` field of the msg_type 1 message sent when the socket opens.
- The stream ID is sent under the key `stream_id`, alongside `protocol_version: 1`, `client_id`, `meeting_uuid` and `media_type`.

**The media request**
- `media_type` is built from flags. In the example, `media_type: 9` is the combination of AUDIO (1) and TRANSCRIPT (8), so the client is asking for both at once. A reviewer who finds 9 should read it as two media kinds, not as a ninth category.